A warehouse agent looks up stock levels with a custom tool, dozens of times per task. Its developer has switched to a server-held conversation and is unsure what the request should contain after Claude asks for a lookup.

On the Claude API, message threads (beta, header `message-threads-2026-08-12`) store the conversation, including Claude's reply, under each response `id`. A continue request, marked with `"thread": {"type": "continue", "previous_message_id": "<previous id>"}`, carries only the messages that came after that response.

Those messages usually begin with a `user` message, which holds one of two things. When the previous response contained a `tool_use` block (Claude's request to run a tool), the message holds the `tool_result` blocks that answer it. When a person has typed something new, it holds that next user turn. After a stock lookup, then, the agent sends a `user` message with the result and leaves the earlier history out.